Listing all clips in the Zoom Clips API is done with a GET request to `/clips`, whose operation ID is `GetUserClips`. Fetching a single clip takes a GET request to `/clips/{clipId}`, and that operation's ID is `GetClipById`. The partner-built Zoom plugin for Claude records both endpoints in `clips.md`, its Clips reference file.

```
GET /clips
GET /clips/{clipId}
```